A business that needs to answer a Google Business Profile review, change its posted hours, edit listing details or publish a post there can do so through Claude with the Windsor.ai plugin. The plugin's Claude marketplace listing extends its editing to Amazon Seller Central listings, GoHighLevel contacts and invoices, Salesforce records and Klaviyo flows, with user confirmation requested before any change goes through.